**Blocking users' mods versus blocking developers' hooks**

A Claude Code administrator who wants to stop only the mods that belong to users (mods are plugins whose code registers hooks) should set `allowManagedModsOnly`. The wider lockdown is `allowManagedHooksOnly` set to `true` in managed settings. That key stops hooks from user, project and local settings, hooks written in an agent's frontmatter, and both hooks and mods from installed plugins that the organization has not force-enabled. Even under this wider lockdown, the mods that ship built into Claude Code continue to run.